The LOIS connector for Claude is read only. LOIS is Filevine's legal AI assistant, and its connector lets a user ask about the documents in one Filevine matter from inside Claude, but it cannot change anything in Filevine. What it does with those documents is supply an answer drawn from them.